**`pointers` and `time` as sources of motion**

`pointers` and `time`, both imported from `claude-code/shader`, drive movement in a Claude Code mod's shader backdrop. `pointers` is where the shader reads pointer movement, since moving the pointer never fires the mod's `ui.pointer` event. `time` holds the seconds since the shader started and suits animation that progresses by itself. They belong to the TypeScript shader file run by a `Shader` element in the Desktop app's Code tab, on Claude Code v2.1.326 or later.

```typescript
import { picture, pointers, shader, time } from 'claude-code/shader'
```